A landscaping-crew scheduler needs a database column that links each customer to the Claude agents allowed to sign in. The first draft stores the company name and compares it loosely.

Workload authorization grants in Claude Managed Agents (beta, by request) supply a proper key: the customer issuer. It is an Anthropic URL identifying the organization that runs the agents, and it appears as the `iss` claim in each grant JWT. Once per customer, the operator of the authorization server:

1. Obtains the issuer URL through a channel where the customer's identity can be confirmed.
2. Checks that it begins with `https://identity.anthropic.com/issuers/`.
3. Saves the full URL with that customer's account or accounts.

At token time, `iss` must equal a stored issuer exactly. Sharing the Anthropic prefix is not enough for a grant to pass.